**Q: How do I know if somebody set a plugin's install setting on purpose, or if it's just picking up a default?**

Check `organization_installation_preference_inherited` on the Plugin object in the Plugins API (Claude Enterprise organizations only). For an organization-owned Plugin, it is true while the Plugin has no organization-wide setting of its own. In that state, the value in `organization_installation_preference`, the organization-wide installation setting, is the default of the Plugin's plugin marketplace:

```json
"organization_installation_preference": "available",
"organization_installation_preference_inherited": true
```

Here `available` comes from the marketplace, not from a setting on this Plugin. The flag is a boolean or null, and it is null for a member-owned Plugin, so don't treat null as false.